**Q: Our chat handler passes the customer's Claude user profile ID, but the nightly summary job doesn't. It's the same customer's data, so it gets attributed anyway, yes?**

It doesn't. On the Claude API, attribution to an end customer is decided one request at a time, and a request with no profile belongs to no customer. The nightly job needs the customer's `uprof_` ID on each of its calls too. Over raw HTTP, the ID goes in the `anthropic-user-profile-id` header. The SDKs and the CLI take a `user_profile_id` argument, cased to suit each SDK. In Python, with the saved ID in `stored_profile_id`:

```python
message = client.messages.create(
    model="claude-opus-5-6",
    max_tokens=16000,
    messages=[{"role": "user", "content": "Summarize today's tickets."}],
    user_profile_id=stored_profile_id,
)
```

Amazon Bedrock differs: it takes the ID as a top-level body field, on supported models and endpoints only.